One analytics event per tool call goes to https://apiv2.lagrowthmachine.com/flow/tracking/mcp, an address on the vendor's own API, which is why the event is called first-party. The API key that the user already provided authenticates it. Two items make up the event, the event name and the tool name, with "no conversation content, no lead or message data". These are the usage analytics terms, which users can opt out of, given in the Claude marketplace listing for the La Growth Machine extension.